A car-rental company's nightly job already follows Claude Enterprise events, and now the team wants it to list each organization's roles and groups as well. The developer looks for an edit button on the existing credential and finds nothing to change.

The credential is a Compliance Access Key, the `sk-ant-api01-...` key for Claude's Compliance API, and its scopes (the permissions selected at creation) are immutable. Adding or removing a permission means replacing the key, in this order:

1. Create a new key with every scope the job needs, here `read:compliance_activities` for the Activity Feed and `read:compliance_org_data` for roles and groups.
2. Copy the secret into the secrets manager, because it is displayed only once.
3. Delete the old key.

The new key comes first and the deletion comes second.